# Troubleshooting: messages fail or safe actions are blocked with server-side Auto mode checks

**Applies to:** Claude Desktop on third-party (3P) with a self-hosted LLM gateway, version 4.16336.0 or later. The key `inferenceGatewayAutoModeServerChecks` (deprecated in favor of **Allow Auto mode**) sends session details so that the provider checks risky actions.

## Symptom: messages fail

1. Turn off `inferenceGatewayAutoModeServerChecks`.
2. Turn off **Allow Auto mode** as well, since the remedy is to switch off both settings.
3. Have users restart.

Before you apply this remedy, know what the off state leaves in place. Manual shell commands in the Claude tab get no check at all while the key is off. A built-in check reviews other risky actions, but it lasts only until Anthropic ends it. Once it has ended, apps ignore the key's off value for those other risky actions.

## Symptom: a safe action is blocked

When the built-in check is not there, a check result that gets dropped can block safe actions. Look at what the gateway relays.

## What to verify on the gateway

* Does it forward the `anthropic-beta` value to the provider unchanged?
* Does it forward `safeguards`, the session details such as rules, folder paths and a user name, unchanged?
* Does it return `safeguard_results` to the app unchanged?
* Does it return tool-use IDs unchanged?

All four are required for server-side Auto mode checks. A gateway that strips or rewrites any of them does not meet the requirement, so confirm each one before you turn the settings back on.